**Where does Claude Code remember my "You should know" topics, and how do I reset them?**

*I marked a few as known by accident and want a clean slate.*

The built-in "You should know" mod (Claude Code v2.1.287 or later) has its data in a file under `~/.claude/plugins/store/`. Look for the name that begins with `cc-plugin-you-should-know`. It holds both your recent notes and the topics you marked as known.

Claude Code removes that file on its own after no session has read or written it for the number of days set in `cleanupPeriodDays`. For an earlier reset, delete the file yourself, and do it while no Claude Code session is running. Deleting it clears the notes along with the known topics.